**My pipeline picks a parser from `mime_type`. It's been crashing on some chat attachments. Isn't that field authoritative?**

It isn't. For files in the Claude Enterprise Compliance API, `mime_type` and the file name can still name the format of the document that the user uploaded, even when claude.ai stored something else, such as text extracted from a Word file. A parser chosen from those fields can therefore be handed bytes in a different format. Identify the format from the returned bytes instead of the name or declared type.

The `size_bytes` and `md5` fields work the other way around: they describe the stored content, not the uploaded file. Compare them with what the file content endpoint returns, and don't expect them to match the user's original in every case.